`zIndex` orders the layers in the Zoom plugin's camera mode quick start for the Zoom Apps SDK, found in Anthropic's knowledge-work-plugins repository. The user's own video is the background at 1, drawn with `drawParticipant` across the `renderTarget` (virtual camera frame) width and height. A branded frame from `drawImage` sits at 2, and an optional `drawWebView` overlay takes 3.

```javascript
await zoomSdk.drawParticipant({
  participantUUID: myUUID,
  x: 0, y: 0,
  width: rtWidth, height: rtHeight,
  zIndex: 1
});
await zoomSdk.drawImage({ imageData, x: 0, y: 0, zIndex: 2 });
await zoomSdk.drawWebView({
  x: 0, y: 0,
  width: rtWidth, height: rtHeight,
  zIndex: 3
});
```